A scientist may let an AI draft an entire piece of research work, beginning to end, and step in only as the reviewer. The safeguard is a standard that the scientist defines: the draft is not released until it reaches that standard. This way of splitting a workflow is one of five in AI Fluency for Scientists (beta) on Claude Academy, where it goes by the name "You at the back".